Which file format should the import script expect? That is the question facing Noor, an engineer at an education nonprofit, who sent Claude a bundle of essay-feedback requests and must now load the output into her team's database.

Her bundle is a Message Batch, the Claude API's term for Message creation requests submitted as a group. The endpoint that delivers the output is Retrieve Message Batch results:

```
GET /v1/messages/batches/{message_batch_id}/results
```

It streams the results of a Message Batch as a `.jsonl` file. Noor fills in `{message_batch_id}` with her batch's ID and writes her importer to read a streamed `.jsonl` file. The `/results` suffix distinguishes this call from Retrieve a Message Batch, which has the same path without the suffix and can be used to poll for completion.